**Porting a spend breakdown off the legacy Anthropic `cost_report`. Will `group_by[]=description` carry over to the new cost endpoint?**

It won't. The `description` grouping of the legacy `GET /v1/organizations/cost_report` is gone from the beta `GET /v1/organizations/analytics/cost` endpoint, so code that keys on it needs rewriting.

The newer endpoint can split cost by `cost_type` and by `token_type`. Neither counts among the five `group_by[]` dimensions a request may carry, so you can group by `model`, `workspace_id` and three more and still add both splits. The extra rows those splits create don't count toward `limit` either, which matters if your parser assumes a fixed page size. These two splits belong to `/cost`.